A clinician-scientist has patient imaging, clinical records, gene data and protein data from one study, and every prebuilt pipeline he tries assumes a different kind of input. He needs a plan shaped to his data rather than to a template.

Biomni, the Claude-based biomedical agent from Stanford researchers, uses what Anthropic's case study calls dynamic workflow composition. It creates input-specific, biologically meaningful step-by-step plans on the fly, without predefined templates. Three further capabilities fit his study. Multi-modal data processing lets it analyze genomics, proteomics, imaging and clinical data simultaneously. Protocol generation produces detailed experimental procedures, which the case study says match expert standards. Cross-domain synthesis identifies connections between disparate research areas to generate novel hypotheses.